A user with a data question phrased in plain English can get an answer from a live Couchbase cluster through the Couchbase plugin for Claude. The question becomes a read-only SQL++ query, built with reference to the cluster's schema, sample data and indexes, and that query is then run and its results returned. The skill responsible is `couchbase-natural-language-querying`.